**Rejected tool calls are missing from Claude Code's tool result event**

Counting rejections from Claude Code's tool result telemetry gives zero every time, because a call that was rejected never runs and so never logs a result; rejections are covered by the separate tool decision event. For the same reason, filtering tool results for `"user_abort"` or `"user_reject"` matches nothing. What tool results can tell you is where an approval came from: `"config"`, `"hook"`, `"user_permanent"` or `"user_temporary"`. Those values are in `decision_source` on the OpenTelemetry event `claude_code.tool_result`, next to `decision_type`, which is fixed at `"accept"`.